**Q: I'm writing onboarding instructions for customers who'll pay for Claude usage through their own org. Who at their company should I tell to do the approval?**

Point them to someone with the Admin role or the Billing role in their Claude organization. Those are the only two roles that can approve your OAuth app for Linked billing on Claude's approval page at `auth.claude.com`. A person who has neither role can't approve, even if they're the one using your product day to day, so name the two roles explicitly in your instructions.

Linked billing is powered by Claude Platform OAuth, which is a Beta Service whose endpoints, parameters, and behavior can change.